**Q: What IAM permissions does Claude Code's self-hosted Agent Proxy need to read AWS Secrets Manager? Can it share a role that has other rights?**

On a VM, the proxy reads secrets as the instance profile, unless another source supplies an identity. In Kubernetes, give the proxy's pod its own IAM role through EKS Pod Identity or IAM roles for service accounts (IRSA).

That identity needs these permissions:

- `secretsmanager:GetSecretValue`, on those secrets alone
- `kms:Decrypt`, on a customer managed key

Don't use a broad role. Any process on the VM can use that identity, so for `aws-secretsmanager:` material, meaning secrets file entries whose value comes from Secrets Manager, grant it nothing else.